Lena, a platform engineer at an online grocer, needs to get a bearer token into her cluster without writing it into a manifest or typing it as part of a command. The token is for the self-hosted Agent Proxy that her Claude Code sessions use, which runs in Kubernetes.

The proxy takes such a value from a Kubernetes Secret that contains the value alone. In her own Bash terminal, Lena runs the following, replacing `<context>` and `<namespace>` with the proxy's cluster context and namespace:

```bash
read -rs TOKEN && [ -n "$TOKEN" ] && printf 'Bearer %s' "$TOKEN" | kubectl --context '<context>' -n '<namespace>' create secret generic example-api-token --from-file=example-api-token=/dev/stdin; unset TOKEN
```

She pastes the token only when the command waits for it. The command adds the `Bearer ` prefix, because the stored value is the whole header value, and prints `secret/example-api-token created`.